A recruiter at a mid-sized logistics firm spends most of her day working in Claude, drafting job descriptions and planning her week. Her candidate and hiring records live in Gem, and she is tired of switching back and forth to look things up.

The Claude marketplace on claude.com lists a plugin called Gem for this case. Its description reads "Access, analyze, and manage your Gem data in Claude." The listing explains the purpose as connecting Gem with Claude "to bring your recruiting data to where you work," which matches her problem of keeping records in one place and working in another.

To set it up, she opens the plugin's page at claude.com/marketplace/plugins/gem and selects "Add to Claude," a link that opens in a new tab.